A backend developer at a logistics firm is contributing a helper to Anthropic's SDK for Rust. One way it can fail deserves a different reaction from the calling program, and she wonders how callers will recognize it.

The CLAUDE.md contributor guide in the anthropic-sdk-rust repository covers this among the rules every client library shares. A failure that a caller may want to handle separately gets a type or value the caller can match on, and it follows the SDK's existing error design. She should look through the existing error types first and reuse one before adding anything, although a family of related failures can have its own type. If her failure comes from another error underneath, she keeps that original error as the cause.